**Catching a slow drift in PR cycle time**

Pull request cycle time describes a team's process, and it can drift slowly without a sharp spike. When it trips a drift rule in the deterministic detection script, the Claude monitoring agent responds with a report for engineering leadership. The AI-native SDLC playbook uses this case in Stage 6 (Maintain) to show that the setup used for production metrics such as the 5xx rate also covers process metrics. That setup is the control-band monitoring harness.